While learning how his agent platform is classified, a developer of a model-railway layout planner writes a toy function. It returns `True` for two different eligibility questions whenever the agent's commands run on his own server under an older retention arrangement.

The function merges two separate statuses of Claude Managed Agents (beta). For zero data retention (ZDR), Managed Agents is not eligible, except for self-hosted Managed Agents under Legacy ZDR, where self-hosted means that the developer's own workers run the tool calls. For HIPAA, Managed Agents is not eligible, no exception is stated, and the status spans all sub-features. The Legacy ZDR carve-out speaks to retention alone. His own helper should read:

```python
def zdr_eligible(self_hosted, legacy_zdr):
    return self_hosted and legacy_zdr

def hipaa_eligible(self_hosted, legacy_zdr):
    return False
```

A self-hosted setup under Legacy ZDR passes the first check and still fails the second.